A raw control character inside a `` !`<command>` `` dynamic context command stops a Claude Code skill or command from running its shell commands. Tabs and newlines are the exceptions, accepted by the Bash tool and the PowerShell tool alike. Under the PowerShell tool, U+FEFF or U+180E causes the same refusal. When either tool turns a command down for this reason, Claude Code reports `No shell command in <name> was run`, naming the skill or command whose file contains it.